**Grain with Claude is just for summaries, right? I'm in sales ops and need clips and account prep.**

No, the example prompts on Grain's Claude marketplace listing go beyond summaries and cover both of those jobs. For clips, the listing suggests: "Find and clip recent moments where customers pushed back on pricing to share with sales." For account preparation, it suggests: "Create a project for AcmeCo with every meeting we've had with them so I can prep for our QBR." The first prompt collects pricing objections for a sales team, and the second gathers a client's full meeting history into one project ahead of a QBR. Grain, which captures and transcribes meetings, supplies the material for both.